Samir, an identity administrator at a university, is tired of tracking who holds which shared secret. When the research office asks for Claude in Word through the university's Azure resource, he wants staff to get in with their existing Microsoft sign-in.

Keyless authentication on the Foundry direct connection path of Claude's Office add-ins (Claude for M365) is the match. The add-in calls the Microsoft Foundry resource with each user's Microsoft Entra ID token instead of the resource API key. Samir must put two things in place. His organization needs its own Entra app registration with the Azure Cognitive Services `user_impersonation` delegated permission, and that permission must be admin-consented. Users must also hold the Cognitive Services User role on the Foundry resource. The resource itself needs at least one Claude model deployed under its default model ID.